**Q:** I hand the `Message` from Claude off to a few other classes, and I'd like any type problems to show up right where I make the call instead of deep in that downstream code. One-liner for that in Java?

**A:** Chain `validate()` onto the response. In the Anthropic Java SDK, this checks upfront that the whole response is well-typed, and you can assign the result to a `Message` as usual:

```java
import com.anthropic.models.messages.Message;

Message message = client.messages().create(params).validate();
```

Without this step, the SDK by default lets a response with an unexpected type through and throws `AnthropicInvalidDataException` only at the moment someone directly accesses the affected property, which in your setup would be inside one of those other classes.